**I'm trying to work out which model calls in my agent are slow and which use the most tokens. Where in the Agent SDK trace do I look?**

Look at the `claude_code.llm_request` spans. When the Claude Agent SDK exports OpenTelemetry traces, each call to the Claude API gets its own span with that name, and its attributes include the model name, the latency and the token counts. These spans sit as children under the `claude_code.interaction` span for the turn, so you can compare the requests made within one prompt-to-response cycle. Traces are a beta feature: they require `CLAUDE_CODE_ENHANCED_TELEMETRY_BETA=1` together with `OTEL_TRACES_EXPORTER`, and the span name and attributes may change between releases.